Users of a tabletop-miniature painting community can pick which Claude model answers in their advice thread, using a dropdown. The maintainer wants lengthy threads shrunk automatically by the server and needs to know which dropdown entries can offer it.

The feature is compaction: when input tokens reach a trigger (default 150K), the Claude API summarizes earlier context server-side. It is in beta, and it is supported on these models:

- Fable 5, 5.1 and 5.2
- Mythos 5, 5.1 and 5.2
- Opus 4.6 and later
- Sonnet 4.6 and later

An entry such as `claude-opus-5-6` qualifies because it falls under Opus 4.6+. For those entries, the TypeScript SDK call goes through `client.beta.messages.create` with `betas: ["compact-2026-01-12"]` and the `compact_20260112` edit in `context_management`. The app must also return each `compaction` block it receives on later requests by appending `response.content` to the history.